Both renames went through, and a developer at a sports ticketing site is writing the runbook for restoring self-hosted Claude Managed Agents backups. She asks whether the database needs anything else before moving on. It does: PostgreSQL plans queries using statistics, and `ANALYZE` rebuilds them for the restored database right after the swap.

For Kubernetes, connect to `<database>` as `<role>`, the names in the server's connection string, and run:

```sql
ANALYZE;
```

Any warnings about system tables in that output can be ignored. For Docker Compose, the equivalent is:

```bash
docker compose exec -T postgres sh -c 'psql -U "$POSTGRES_USER" -d "$POSTGRES_DB" -c ANALYZE'
```

In both cases the target is the database that now carries the original name, not the `_upgraded` one.